**What a per-session `model` override discards**

A per-session `model` override, given at session creation in Claude Managed Agents, takes the place of the agent's whole `model` object for that session, with no merging. Suppose the agent stores the first object below and the override supplies the second:

```json
{"id": "claude-opus-5-6", "effort": "max", "inference_geo": "us"}
{"id": "claude-opus-5-6"}
```

The session runs at the default effort level of `claude-opus-5-6`, because the override has no `effort`. It also runs without the agent's geography pin, because the override has no `inference_geo`.